**Q: What headers does creating a dream need?**

Create a Dream (`POST /v1/dreams` in the Claude API, which starts a job that reorganizes a memory store using past sessions) is a beta endpoint, so every request must send `dreaming-2026-04-21` in the `anthropic-beta` header. The endpoint also takes two optional string headers, `anthropic-version` and `anthropic-workspace-id`. A curl call can send headers like these, with the JSON body in a file of your own:

```bash
curl https://api.anthropic.com/v1/dreams \
    -H 'Content-Type: application/json' \
    -H 'anthropic-version: 2026-10-21' \
    -H 'anthropic-beta: dreaming-2026-04-21' \
    -H "Authorization: Bearer $ANTHROPIC_API_KEY" \
    -d @dream-request.json
```

The body must contain `inputs` and `model`.